**Ping Identity as an identity provider for Claude**

Single sign-on (SSO) lets people reach Claude through an identity provider that their organization already runs. Ping Identity can fill that role through either of two products, PingOne or PingFederate. The integration applies to Claude Team plans, Enterprise plans, and Console organizations.

Several conditions must be met before configuration begins. The organization needs a Team plan, an Enterprise plan, or a Console organization, and a Console organization must have a parent organization. The organization's domain also has to be verified in Claude's Identity and access settings.

Administrative access is required on both sides of the connection:

| Side | Required access |
|---|---|
| Claude Team or Enterprise plan | Owner or Primary Owner role |
| Claude Console organization | Admin role |
| PingOne | Environment Admin access |
| PingFederate | Admin access |

Ping needs certain values from Claude to complete the connection: the ACS URL and the Entity ID, which are entered when configuring SAML sign-in, and the credentials for SCIM provisioning. All of them come from the WorkOS setup flow, the SSO setup flow inside Claude's Identity and access settings. They are not obtained by contacting Support.

The starting point for that flow depends on the type of organization. Team and Enterprise plans use claude.ai/admin-settings/identity, and Console organizations use platform.claude.com/settings/identity. The administrator starts the flow at the matching address and keeps it open next to the Ping admin console while working through the setup steps.